**Can I choose which model new conversations open with for my whole Claude Enterprise org? I don't want to revisit it every time a model launches.**

Yes, under Organization settings > Models, where there are two options. "Anthropic recommended" fits your wish: it updates automatically as new models ship, with no manual upkeep. Today that means Claude Sonnet in chat and the unified Claude experience, and Claude Opus in Claude Code and Claude Cowork. The other option, "Choose your own," fixes a specific model as the org default and holds it until you change it. Admins pick that one to standardize on a known model for predictable consumption.